**Worked example: a locked-out user meets the "account" route**

This example follows one ticket through the Python routing workflow in the Claude Cookbook recipe "Basic workflows" (December 19, 2024). Routing means that a first model call picks a specialized prompt, and a second call answers with that prompt.

*The ticket.* John had spent an hour trying to log in and kept getting an "invalid password" error. He marked the matter urgent because a report was due by end of day.

*The decision.* The recipe's `route` function prints its working before it returns a reply. For John's ticket the published sample output began with this line:

```
Available routes: ['billing', 'technical', 'account', 'product']
```

A "Routing Analysis" came next. In it the model granted that technical aspects might be involved, but judged the primary concern to be restoring account access. The output then read `Selected route: account`, so the ticket did not go to "technical".

*The prompt that answered.* The "account" route holds these instructions:

```python
"account": """You are an account security specialist. Follow these guidelines:
    1. Always start with "Account Support Response:"
    2. Prioritize account security and verification
    3. Provide clear steps for account recovery/changes
    4. Include security tips and warnings
    5. Set clear expectations for resolution time

    Maintain a serious, security-focused tone.

    Input: """,
```

*The reply.* The sample response opened with "Account Support Response:", as guideline 1 requires. It asked for identity verification, listed password reset steps, warned against sharing reset links, and gave expected resolution times. The other three routes fix their openings in the same way through their first guideline: "Billing Support Response:", "Technical Support Response:" and "Product Support Response:".